**My Terraform apply for Claude's customer-owned storage failed partway. Should I wipe the folder and begin again from scratch?**

Keep the folder. When you set up a Google Cloud Storage bucket for Enterprise Frontier Safeguards (beta), an apply or **Test setup** failure with no specific documented fix calls for applying again from the same folder with the same values.

If the project is new and Google Cloud refused a grant or the bucket, wait 10 minutes before you apply again. Some failures do have their own fix, so read the message first: a plan with a tainted grant must not be applied, and a bucket name that's already taken needs a new name and a new empty folder.